# Two MCP requests, and how a tool call looks from Claude Code

An MCP server exposes tools, which are functions Claude can call. Two JSON-RPC requests are worth knowing when you build one. Discovery uses `tools/list`, which Claude sends on connecting to learn what the server offers:

```json
{"jsonrpc":"2.0","id":2,"method":"tools/list","params":{}}
```

Use of a tool travels as `tools/call`, whose params hold the tool's `name` and its `arguments`:

```json
{"jsonrpc":"2.0","id":3,"method":"tools/call","params":{"name":"roll_dice","arguments":{"sides":20,"count":3}}}
```

Consider a small JavaScript server built on the MCP TypeScript SDK that serves a `roll_dice` tool over Streamable HTTP at `http://localhost:3000/mcp`. Either body can be POSTed to it with `curl`. Its reply to the call is a server-sent event, and the `data` line carries whatever `content` the tool's handler returned:

```text
event: message
data: {"result":{"content":[{"type":"text","text":"Rolled 3d20: [16, 10, 20] total=46"}]},"jsonrpc":"2.0","id":3}
```

Claude Code, Anthropic's command-line coding tool, shows the same kind of exchange under a longer name. It labels MCP tools `mcp__<server>__<tool>`, so with the server registered as `quickstart`, `roll_dice` becomes `mcp__quickstart__roll_dice`. Running `claude -p` with `--output-format stream-json --verbose` prints one JSON object per line, among them these two, with surrounding fields removed:

```text
{"type":"tool_use","name":"mcp__quickstart__roll_dice","input":{"count":3,"sides":20}, ...}
{"type":"tool_result","content":[{"type":"text","text":"Rolled 3d20: [9, 14, 5] total=28"}], ...}
```

The `tool_use` block's `input` holds the arguments Claude chose, and the `tool_result` block that follows holds the server's text. Unrelated tool calls can come earlier in the stream, so search by `name` and don't assume the first `tool_use` is yours.